**Every week I rebuild the same channel readout by hand. I thought Claude only did things when I messaged it, so can it really take this over?**

Claude can run recurring work as a scheduled task, which is a task you describe once along with how often it should run. A weekly channel readout and a monthly campaign report are both good fits. You still have a step to do after each run: check the numbers against the reports they came from before you present them. Also open the task after you create it and check its approval mode. Scheduled tasks have their own approval mode, and a new one may be set to act without asking.